Preventing the 400 error "Tool reference 'unknown_tool' not found in available tools" comes down to one check before sending a Claude API request that uses tool search: can any tool be discovered that the request doesn't define? Discovered tools are named by `tool_reference` blocks, and the API looks each name up among the definitions it was sent. An entry like `{"name": "my_tool", "description": "Full description here", "input_schema": {"type": "object"}, "defer_loading": true}` satisfies the lookup for `my_tool`. Such entries go in the request's `tools` array.